`queued_turn_count`, the `SDKResultMessage` field in the TypeScript Agent SDK (v0.3.242 or later) that counts messages sent with `origin: { kind: "human" }` still waiting in the command queue, is not present on every result. Claude Code omits it from the final result that it emits after a crash or a fatal startup error. That final result may also carry zeroed totals.